Multi-agent architectures, as Anthropic's guide "Building Effective AI Agents" defines them, coordinate multiple specialized agents to tackle complex problems that exceed the capabilities of a single generalist system. Tasks are decomposed, distributed and executed across the agents, which often have distinct expertise for specific types of queries. The results from those agents are then synthesized into a coherent response.